**The 501st domain entry in a Claude Tag Bundle**

An integration that has created only 460 allow and block rules can still be unable to add one more, if people have put another 40 into the same Bundle. Capacity is 500 domain entries per Bundle, whoever added them. Once that total is reached, `POST /domains` in the Claude Tag API (a beta for Claude Enterprise organizations only) answers with status `400`, and the error code in the response is `domain_limit_exceeded`.